**Seeing which background sessions need your input**

Claude Code sessions can keep running with no terminal attached, and these are called background sessions. When several are running, some of them may need input from you. Running `claude agents` opens a screen that shows which ones do and that also lets you start new background sessions. That screen is named agent view, and its status is research preview.